The `platform` setting points the Anthropic Terraform provider (beta) at a cloud offering. Claude Platform on AWS takes `platform = "aws"` along with `aws_region`, `aws_account_id` and `workspace_id`. Claude Models on Google Cloud (Anthropic managed) takes `platform = "google_cloud"` with `google_cloud_project` and `workspace_id`. The AWS form, using variables declared elsewhere in the configuration:

```hcl
provider "anthropic" {
  platform       = "aws"
  aws_region     = var.aws_region
  aws_account_id = var.aws_account_id
  workspace_id   = var.workspace_id
}
```